A computer science lecturer is preparing a talk on coding agents. A student has asked whether an agent that loops on a task is just reading its own last answer and replying to itself, and the lecturer wants to answer accurately.

For the Ralph Loop plugin for Claude Code, from Anthropic's claude-plugins-official repository, the answer is no. The loop is called "self-referential" because Claude sees its own previous work in the files and the git history. Its output is not fed back as input, and the loop does not mean that Claude talks to itself. The same prompt is repeated every time, and what changes between rounds is the project, since Claude's work persists in files. Each iteration sees the earlier attempts and builds incrementally toward the goal.